Nadia teaches an evening SQL class, and her students use different warehouses at work. One asks how to see an earlier state of a table, another how to store yes-or-no values, and a third what happens to blank entries in an average.

The SQL dialect reference of the data-context-extractor skill (data plugin, Anthropic's knowledge-work-plugins repository) notes a dialect-specific feature for each. For Databricks it lists two Delta features: `DESCRIBE HISTORY`, and time travel with `VERSION AS OF`. For PostgreSQL/Redshift it notes a native BOOLEAN type that uses `TRUE`/`FALSE`. For BigQuery it says that in aggregations most functions ignore NULLs, the missing values, and it points to `IFNULL()` or `COALESCE()` for handling them. Nadia tells the third student that the reference says "most" functions, not all.